The Analytics API for Claude Enterprise, which delivers usage and cost data programmatically, covers skills, plugins and artifacts. In it, skills report their own usage and cost. Anthropic's announcement of July 2, 2026 also introduced new endpoints, and these track plugin adoption and artifact creation.